Noor is writing her first server to give Claude Code access to a lab's sample inventory. It shows as connected, yet Claude never uses it. To find out why, she keeps asking Claude to list what it can call and adding print statements to the server.

A quicker check is the `/mcp` command, which covers MCP (Model Context Protocol) servers, the programs that supply extra tools to Claude Code. Version 2.1.128, released May 4, 2026, made `/mcp` show the tool count for connected servers and flag servers that connected with 0 tools. Noor types:

```
/mcp
```

If her inventory server is flagged with 0 tools, the connection succeeded but no tools came with it. A count lower than she expected would tell her that some tools are missing.